A logistics software vendor deploys its route-planning assistant on whichever cloud each customer already uses. One customer is on AWS, another on Google Cloud, a third on Microsoft. The developers want Claude to reason longer on tangled routes and ask whether that ability exists everywhere they ship.

Adaptive thinking, where Claude determines per request whether to think and for how long, is stable on all of these platforms:

* Claude API
* Amazon Bedrock, including bedrock-runtime
* Claude Platform on AWS
* Claude Models on Google Cloud, both Anthropic managed and Google managed
* Microsoft Foundry

So the vendor can plan on the feature for all three customers, provided each deployment uses a model that supports it, such as `claude-opus-5-6`. Adaptive thinking is also eligible for zero data retention (ZDR), with restrictions that apply to Covered Models.